When one turn hit its token limit, the agent's attempt at the task stopped there. That rule governed the Claude Fable 5.2 and Claude Opus 5.5 runs in a test of roughly 130 repository tasks, where each task got a single try in a plain API agent loop. The limits compared were 128,000, 64,000 and 16,384 tokens. This test is Anthropic's internal repository-task benchmark for output caps.